cocounsel-legal (Thomson Reuters) is a plugin listed in Anthropic's Claude for Legal repository. It has one command, `/cocounsel-legal:deep-research`, backed by the deep-research skill. The command runs Westlaw Deep Research in three steps: it starts the research, polls it, and presents a fully cited report. As with all output from the repository's plugins, the report is a draft for attorney review.